Wanting both a mandatory tool call and arguments that fit the schema leads, on Claude Opus 5 or Claude Fable 5, to `tool_choice` `{"type": "any"}` plus `strict: true` on the tool. After a move to Claude Opus 5.6 or Claude Fable 5.2, half of that recipe fails, since these models return a 400 for forced tool use in the Claude API. The `strict: true` half stays and is used with `{"type": "auto"}`. Arguments are schema-valid when `stop_reason` is `tool_use`, but `auto` promises no call, so the code checks for one and retries.